**Glossary: effort terms on Claude Platform**

**Effort.** A parameter that controls the number of tokens Claude spends when it responds. It lets a developer trade thoroughness against token efficiency without changing models. More effort buys capability with tokens, and less effort gives some capability back for speed and lower cost. It acts as a behavioral signal, not a strict token budget, so Claude still thinks on sufficiently difficult problems at lower levels, just less. It is the recommended control for thinking depth wherever adaptive thinking is available.

The five level entries are a general guide. Where the recommendations for a specific model differ, those take precedence.

**`low`.** The most efficient level, with significant token savings and some reduction in capability. It suits simpler tasks that need top speed and the lowest cost, subagents among them.

**`medium`.** A balanced level with moderate token savings, typical for agentic tasks that weigh speed, cost and performance together.

**`high`.** The level at which Claude uses as many tokens as excellent results require. Complex reasoning, difficult coding problems and agentic tasks are its usual uses.

**`xhigh`.** Extended capability for long-horizon work. The typical case is an agentic or coding task that lasts more than 30 minutes and has a token budget in the millions. Most models that support effort offer it, but not all.

**`max`.** Absolute maximum capability, where the output token limit is the only constraint on spending. It targets tasks that call for the deepest reasoning and the most thorough analysis, and it is available on most models.

**Per-message effort.** A way to change the level in the middle of a conversation through a per-message `output_config` while keeping the prompt cache intact. Claude Fable 5.2, Claude Mythos 5.2 and Claude Opus 5.6 support it on supported platforms.